**Checking key polling and discovery settings for a federation issuer**

Fetch failures since the last success, the time the last successful fetch completed, and the time of the next scheduled fetch are given by `consecutive_failures`, `last_fetched_at` and `next_poll_at`, all inside `poll_status`, which is typically null for inline-key issuers. An optional custom CA (`ca_cert_pem`) and a discovery URL that differs from the issuer URL (`discovery_base`) sit beside `type: "discovery"` in a discovery-mode `jwks` object. Both objects appear in the example response of Create Federation Issuer, the Claude API's `POST /v1/organizations/federation_issuers` call for workload identity federation.